Nineteen tools appear on Belvo's page in the Claude marketplace. Three of them, `get_connection_link`, `list_connections` and `list_products`, carry no group prefix. The other sixteen start with `fiscal_` (six tools), `open_finance_` (six tools), `imss_` (two tools, for IMSS records in Mexico) or `inss_` (two tools, for INSS records in Brazil). The full set belongs to Belvo MCP, a connector that Claude can use to answer money questions from a user's own financial information.